The backend of a pub-quiz question bank tracks its bulk fact-rewording work with a simple counter. It adds one when a job is submitted to Claude and subtracts one as soon as the submission is accepted. The counter nearly always reads zero, so it gives no warning about capacity.

The Claude Message Batches API measures its processing queue differently. The limit counts batch requests, which are the individual parts of a Message Batch. A batch holding 8,000 quiz questions counts 8,000 times, not once. Acceptance doesn't free the space either, because a batch request stays in the processing queue until the model has successfully processed it.

A corrected counter adds the number of batch requests in each submission and subtracts them only after successful processing. The total is compared with the tier's queue cap: 200,000 on Start, 300,000 on Build, or 500,000 on Scale.